**Why a SIEM and the Security posture endpoint can disagree**

A change to a Security posture attestation can appear in one Compliance API source and be missing from the other. Late delivery by the Activity Feed is one cause. The other is that the Security posture endpoint returns current results and retains nothing earlier. To learn what is absent from your security information and event management (SIEM) store, run a daily check of stored events against current results. That comparison is unnecessary if current results are all you report.